**Q: My target is privately held, so there's no 10-K to read. I assume that means the company research part of the initiating-coverage skill just doesn't apply?**

It does apply. Task 1 (Company Research) of the initiating-coverage skill, found in the equity-research plugin of Anthropic's anthropics/financial-services repository, has its own list of sources for private companies. It draws on the company's website and blog, and on press releases and media coverage. Management bios come from LinkedIn, and funding history comes from Crunchbase or PitchBook. The SEC filings in the workflow, such as the 10-K annual report and the DEF 14A proxy statement, are marked as being for public companies.